Call-now, fetch-later execution entered the Model Context Protocol (MCP) as the experimental tasks feature of the `2025-11-25` specification, following SEP-1686 (created 2025-10-20). In the draft MCP specification, the feature no longer belongs to the core protocol. A developer looking for tasks in that draft finds them in an extension defined by SEP-2663, whose identifier is `io.modelcontextprotocol/tasks`.